**Q: After I decide on an answer, can Cowork handle the Slack reply and the Jira ticket too? Will it send things without asking?**

Yes, Claude Cowork can do both through connectors, which link Claude to your other tools. With a messaging connector (Gmail, Slack), Claude drafts the reply in the tool you'd send it from. With a task-tracker connector (Jira, Linear, Asana), it posts your decision, links the source, and marks the ticket done. One prompt can cover both:

```
Draft a reply to [the product manager] in [your messaging tool] — my view: [your call on the question]. Then close the ticket in [your task tracker]: post my decision and the brief's list of what the question reopens, link the source review, and mark it done.
```

In Manual mode, Claude asks before it sends or changes anything, unless the tool is set to Always allow.